After four back-and-forth prompts about a checkout page, Tomás could no longer tell which edits came from which request. His workaround was to open each file Claude Code had mentioned and compare it against his memory of the old version.

Claude Code has a command for this:

```
/diff
```

A diff is the before-and-after of a change, listing the lines removed and the lines added, file by file. `/diff` opens an interactive viewer that shows his uncommitted changes in that form, so he reads what was really edited instead of relying on Claude's description. The viewer can also show what each of Claude's turns changed. That lets Tomás trace an edit to the turn that made it, for example to see whether the price-formatting change arrived with his second request or his fourth.